**Q: I asked Claude Code to write up our plan as a proposal for my team. I expected one of those artifact web pages and got a different kind of link. What happened?**

Your session has the Claude Docs connector connected, which `/mcp` shows as `claude.ai Claude Docs`. With it connected, Claude Code sends a request for a document meant for other people to Claude Docs instead of publishing an artifact page, the live web page on claude.ai that it uses for things like dashboards and annotated diffs. Specs, proposals, and write-ups of the plan you worked through in the session all count. Once the draft is done, Claude hands you the doc's link, and that link is what you received.